# Questions from a Claude Enterprise team moving to the Usage and Cost Analytics API

**Can we keep calling `/v1/organizations/usage_report/messages` and `/v1/organizations/cost_report`?**
No. Those legacy Usage and Cost API endpoints aren't available to Claude Enterprise organizations. The beta endpoints `/v1/organizations/analytics/usage` and `/v1/organizations/analytics/cost` serve you instead.

**How much of our request code survives?**
The credential and `anthropic-version` header stay, as do `starting_at`, `ending_at`, `[]` on array parameters, the names of pagination, token, and cost fields, and the `1m`, `1h`, and `1d` usage widths. One header is new on every call: `anthropic-beta: analytics-usage-cost-2026-08-24`.

**Why are our token totals larger than before?**
The legacy usage report skipped some Claude products, among them Cowork, text chats in Claude, and Claude Code in the terminal. The Analytics API includes them.

**Why are `workspace_id` and `api_key_id` `null`?**
That is what the Analytics API returns for both fields in a Claude Enterprise organization.

**What are the rows with `model: null`?**
Code execution shows up that way on the usage endpoint; the legacy usage report didn't list it. You also gain `requests` on both endpoints and `total_tokens` on usage rows.

**How do we get our daily table back?**
Send `time_bucket_width=1d`, your existing `group_by[]`, and `limit=1000`, then page through. Add `order_by=time&order=asc` for date order. In the Python SDK the call is `client.beta.organization.analytics.usage.list(starting_at=..., ending_at=..., time_bucket_width="1d", group_by=["model"], limit=1000)`. Collect rows by `starting_at` and write zeros for days with no rows.

**Should yesterday be zero-filled too?**
Leave recent days unfilled, because their data might still be on its way. Legacy usage appeared in about 30 minutes and legacy cost was daily; the Analytics API typically refreshes within 4 hours and can take 24.